**Why a conversation's length keeps getting shorter**

A translation agency's reporting tool measures how long each Claude Code conversation ran by subtracting its start time from its end time. For one long-running conversation, the figure shrinks with every monthly report.

The numbers come from the Compliance API's local session endpoints, which cover sessions on users' machines in Claude Enterprise organizations. A local session is captured as the series of Claude API inference calls that the client made, and retention expires each call individually. `created_at` is the UTC time of the earliest call still retained, so it moves forward as old calls age out. `updated_at`, the UTC time of the latest call, is not affected by that expiry. When the final call ages out too, the session is no longer returned.

The subtraction therefore measures the retained span, and the tool should label it that way.